Between 1 and 255 characters is the permitted length for an RBAC Group's new name when a Claude Enterprise organization renames the group through the Claude API's beta Update RBAC Group endpoint. An empty string falls below the minimum, and 256 characters exceed the maximum. The value travels in the JSON request body, for instance `{"name": "Engineering"}`, in an optional field that takes a string or null. That field, the endpoint's sole body parameter, is `name`.